**Main rule for Zoom Meeting SDK work in Unreal?**

Keep wrapper behavior and core SDK behavior apart. The Unreal architecture page in the Meeting SDK skill of the partner-built Zoom plugin for Claude (anthropics/knowledge-work-plugins) names this as its key concept and says to "Always separate" the two. Wrapper behavior is Unreal-specific: it belongs to the Unreal wrapper layer, which adapts methods for Blueprint and C++. Core SDK behavior follows native reference semantics and belongs to the core Meeting SDK layer, which the page treats as the native behavior baseline.